If you interrupt a Claude Code turn by sending queued messages with `Ctrl+Enter`, or if Claude Code is exiting, the `Interrupt` hook is not executed, so a log built on it has no entries for those cases. For other interrupts of the main conversation, such as `Esc`, the hook runs with a default `timeout` of 30 seconds, and you are free to send another prompt before it finishes. The `Interrupt` event requires Claude Code v2.1.335 or later.